**Browser use runs in your environment: two consequences**

`browser_toolset_20260801` puts the browser in your environment, with nothing running on Anthropic's side. One consequence is that the sites Claude visits see the network identity of your executor, the code that carries out the browser calls. The other is that page content reaches the Claude API only as the tool results you return. Before enabling the browser use tool in a product, inform end users of the relevant risks and obtain their consent.